**Logging spend per group on a Claude apps gateway**

*We track caps per developer on our Claude apps gateway, but my manager wants spend logged by group as well. Is there a switch for that?*

There is. Set `billing_group_tag` in the `admin` block of `gateway.yaml`, the gateway's YAML configuration file. The value is a short label, such as `team`, and setting it turns on logging spend by group:

```yaml
admin:
  billing_group_tag: team
```

The field is optional, like the `admin` block that contains it. Check your version first, because `billing_group_tag` requires v2.1.327 or later. The gateway reads its configuration file once, at startup.